**Worked example: sizing a fan-out job against the Ruby client's pool of 99**

A nightly Ruby job classifies 150 product descriptions with Claude Opus 5.6. It starts one thread per description and shares a single `Anthropic::Client`.

```ruby
anthropic = Anthropic::Client.new(timeout: 20)

descriptions.map do |text|
  Thread.new do
    anthropic.messages.create(
      max_tokens: 1024,
      messages: [{role: "user", content: "Classify: #{text}"}],
      model: Anthropic::Model::CLAUDE_OPUS_5_6
    )
  end
end.each(&:join)
```

*Count the connections.* In the Anthropic Ruby SDK, a client instance carries its own HTTP connection pool, 99 connections by default. If all 150 threads send at the same moment, 99 of them check out a connection and 51 find the pool empty.

*Follow the 51.* They wait for a connection to become available. The 20-second timeout keeps running while they wait, since queue time counts toward it. A thread that waits 12 seconds has 8 left. When the limit passes, the SDK raises `Anthropic::Errors::APITimeoutError`, and timed-out requests are retried by default.

*Choose a fix.* Building a client inside each thread would create 150 separate pools and goes against the recommendation for most settings, which is one client per application. The job can instead limit itself to 99 or fewer concurrent calls, or set a `timeout` that leaves room for queueing.

*Watch the result.* Have the application register an OpenTelemetry tracer provider. With a provider in place, the SDK emits a span (OpenTelemetry's record of one operation) for each request that it sends.